**Removing `awsAuthRefresh` to end an AWS SSO loop**

`awsAuthRefresh` is a setting in the Claude Code settings file that Claude Code re-runs when it finds AWS credentials expired. With AWS SSO on Amazon Bedrock, it can cause browser sign-in tabs to open again and again. If that happens, remove the setting from the settings file. Then sign in from your shell before you start Claude Code, substituting the name of your AWS profile:

```bash
aws sso login --profile=your-profile-name
```